**AI Fluency for Scientists (beta): course overview**

AI Fluency for Scientists is a beta course on Claude Academy. It is a structured program that teaches an AI-fluent way of approaching your work. The course contains 40 lessons and takes about 3 hours from start to finish. Finishing it does not earn a completion badge.